**Lovable MCP Server: which tools deal with my account and workspaces?**

Three tools fall in that group: `get_me`, `list_workspaces` and `get_workspace`. The Lovable MCP Server is the Lovable connector in the Claude marketplace, and it lets you create, iterate on, inspect and deploy Lovable projects. Among its tools, `get_me` is the one on the account side, while `list_workspaces` and `get_workspace` are the pair for workspaces. Two further tools also carry "workspace" in their names, `get_workspace_knowledge` and `set_workspace_knowledge`, but those belong with the server's knowledge tools.